**Dragging from one point to another in the Claude browser toolset**

Moving something across a web page with the left mouse button takes three steps: press at a starting point, drag to an end point, and let go. The Claude Messages API's browser toolset bundles these steps into the `left_click_drag` tool, whose input is a `BrowserLeftClickDragInput`. The start goes in `from` and the end goes in `target`. Each must be a `BrowserCoordinateTarget`, a pixel position in the viewport. Element references, such as the "ref_7" style values returned by `read_page` or `find`, are not valid for a drag.

```json
{
  "from": { "type": "coordinate", "x": 50, "y": 80 },
  "target": { "type": "coordinate", "x": 50, "y": 400 }
}
```